Something has to record which of your user profiles belongs with which customer's Claude organization. In Linked billing, a feature of the Claude Platform OAuth beta, that record is called a connection. You receive its identifier, the connection ID, at the moment you link the customer: the code exchange returns it alongside the customer's OAuth tokens, including the access token that can bill only that customer.